Tomás supports three Slack channels for an engineering department. All three need the same @Claude settings, and one of them also needs a second set of its own. He wonders whether he must choose one set per channel.

He does not have to. The settings for @Claude, the agent that responds when tagged in a connected chat surface, can be grouped into identity profiles, which are named, reusable bundles of policy. The `config-guide` skill of the claude-tag-troubleshoot plugin explains that profiles are bound to scopes, and it names three kinds: the organization, a workspace agent scope, and a channel agent scope. One profile can be bound to many scopes, and one scope can have many profiles bound to it. Tomás binds the shared profile to all three channel agent scopes, then binds the second profile to the one channel agent scope that needs it.